**Q: I'm new to this. People describe Claude Code as an "AI agent," but what does that term actually mean, and how does it work underneath?**

An AI agent is software that can interact with its environment and perform actions in order to complete a defined goal. The core mechanism is a large language model operating in a loop in real time, rather than producing one reply and stopping. Claude Code, Anthropic's agentic coding tool, is an example. Give it a goal in your project, and it can run your tests, read the output, and use that output to decide what to do next.